Stage 2: Design of Anthropic's AI-native SDLC playbook folds requirements and design into a single prompted session. Claude takes the accepted `intent.md`, the proto-spec of the idea, and produces a requirements and design spec saved as `spec.md`. The organization's skills for brand, security, compliance and UX constrain the spec, and Claude flags areas of concern. The playbook says the traditional split, where analysts formalize requirements and designers parse them into a design, exists for accountability but is "slow and lossy."